**One afternoon with a plugin, seen from a member's chair**

Priya, an analyst in a Claude Enterprise organization, uses an organization-owned plugin for monthly reporting. Following her session shows what each component does.

She starts by typing `/month-end`. That is a command, a saved prompt that a member runs by entering `/` and its name. The task involves a variance table, so Claude loads the plugin's formatting skill, a set of instructions and files that it pulls in when a task calls for them. Priya did not have to request it.

Claude then needs figures from the ledger system. The plugin's MCP server supplies them: it is a Model Context Protocol connection from Claude to tools and data in another system. Just before Claude uses the tool, a hook runs automatically, because hooks are actions triggered by session events. To convert an export, Claude runs the plugin's CLI, a command-line program that the plugin allows it to execute. It hands the reconciliation step to an agent, a helper assistant with instructions of its own.

Two records in the Plugins API explain why Priya had this plugin, and this build of it:

- **Access.** The plugin's `owner.type` is `organization`, so its installation settings decide who can use it. Had it been a colleague's personal plugin (`owner.type` `user`), shares would decide, and only that colleague manages them, in claude.ai.
- **Build.** She received the version in `served_version_id`. The other pointer, `latest_version_id`, marks the newest version. With `served_version_pinned` at its default of `false`, the served version normally follows the newest, although the two differ while a version waits for its content scan.